**Short jobs finish fine on Claude Sonnet 5, but our long research runs at `high` effort get cut off mid-sentence. How do I diagnose this?**

Look at the response's shape and its stop reason. If it's almost entirely thinking, followed by a truncated answer and `stop_reason: "max_tokens"`, the output budget was too tight.

`max_tokens` is a hard limit covering thinking and response text together. On long tasks, adaptive thinking, which Claude Sonnet 5 uses by default, can consume a large share of that limit. Running at `high`, `xhigh` or `max` effort therefore calls for spare room in `max_tokens` for thinking and tool calls.

Either of two changes resolves it: raise `max_tokens`, or drop effort to `medium`. Keep in mind that `medium` reduces token usage by trading off intelligence.